Months ago, Hana, a systems administrator at an architecture practice, flipped a switch so that Claude Desktop would stop asking the model provider behind her LLM gateway to vet Claude's actions. She assumes that the switch will hold indefinitely.

It won't. The switch is **Server-side Auto mode checks**, and turning it off hands the review of Auto mode's actions to Claude Code's built-in safety check. That check ends for all organizations on February 16, 2027. Afterward, Claude Desktop 19.9903.1 or later asks the provider for the review even on devices where the setting is off. The one exception is the review of shell commands in **Manual** mode.

The setting is deprecated in favor of **Allow Auto mode** (`autoModeEnabled`). Hana can either get her gateway to pass the provider's review through, or turn off **Allow Auto mode**, which removes Auto mode from both tabs once each user quits and reopens the app.